**What does the Mintlify plugin for Claude actually do?**

The Mintlify plugin, which appears in the Claude plugin marketplace on claude.com, is meant for building documentation sites on Mintlify. Its listing names three jobs. It takes files that are not written in markdown and converts them into properly formatted MDX pages. It adds new content and modifies existing content while using Mintlify's components correctly. It also automates updates to the documentation. In short, it covers bringing material into a Mintlify site in the right format, editing that material with the correct components, and keeping the docs updated.